**Q: My boss says that if we roll Claude out to staff we get a different model than our developers would get through the API. Is that how Anthropic splits it?**

No. On its Claude enterprise solutions page, Anthropic says the same frontier models power every surface, from business apps to developer tools. The split it describes is about how an organization uses Claude. One route is Claude Enterprise, which deploys Claude to the workforce so that employees can work with it directly. The other is Claude Platform, which gives access to the Claude API so that the organization can build Claude into its own products. Anthropic invites organizations to pick the products and platform that fit their teams, whether they are collaborating with Claude at work or building their own products and offerings.